Usage and cost reporting for a whole parent organization depends on two conditions: Centralized Management, and one or more organizations on the Claude Enterprise plan under that parent. With both met, either an owner or an admin of the parent organization can go to **Identity and access** on admin.claude.com and open the API keys page. There, **Create key** leads to entering a name and choosing the scope that enables the reporting, `read:analytics`.